A user pasted an access key into a DevOps assistant, and the developer deleted it from the saved chat. The next Claude API request failed with "The block is bound to a different conversation," since content before a thinking block had changed.

The usual quick fix is setting `prefix_mismatch_behavior` to `"drop_block"`, with the beta header `thinking-binding-controls-2026-08-01`. It is the wrong choice here, because `"drop_block"` leaves the thinking in the stored history. After removing a secret, personal data, or injected text, she should take out the invalid thinking blocks by hand.

Manual removal also fits two other cases. One is when the setting can't be sent. The other is when thinking is off, as `"disabled"` or `"between_tools"`: `"drop_block"` needs `"adaptive"`, which would turn thinking on and add output tokens.